A car dealership group runs an inventory agent on Claude Opus 4.6 that types stock numbers into desktop software. A new engineer budgets about 4,500 fixed tokens for each request, a figure he remembers from another project, and finds it doesn't match this agent.

That figure belongs to `computer_toolset_20260801`, the toolset version of Claude's computer use tool. Claude Opus 4.6 supports computer use only through `computer_20251124`, an earlier beta version that requires the `computer-use-2025-11-24` header.

The two earlier versions, `computer_20251124` and `computer_20250124`, have their own overhead. They add 466–499 tokens to the system prompt, plus about 735 input tokens for each tool definition, a number measured with `computer_20250124`. He puts those values in the budget and notes that they don't apply to `computer_toolset_20260801`, so they must be replaced if the agent later migrates to the toolset on a model that accepts it.